The model's output for a request in a Claude API Message Batch is found at `result.message` on that request's line of the results file. This `message` field has the type `BetaMessage`, and it belongs to the result variant whose `type` is `"succeeded"`, so check `result.type` before reading it. The beta object that combines `type: "succeeded"` with a `message` is named `BetaMessageBatchSucceededResult`.